**Q: If Claude Code picks another model by itself when the default one is missing on Vertex, why bother pinning at all?**

You're right that there is a safety net. On Google Cloud's Agent Platform (the current name for Vertex AI), Claude Code falls back at startup to an earlier or lower-tier model when its default model is unavailable. What the fallback doesn't give you is control over timing. Pinning, which means setting the `ANTHROPIC_DEFAULT_*_MODEL` environment variables to specific Agent Platform model IDs, lets you as the administrator decide when your users move to a new model. For a deployment with multiple users, pin the versions even though the fallback exists.